**OpenTelemetry events and the Analytics API for plugin usage**

OpenTelemetry events and the Analytics API count Claude Code plugin installs and skill activations across every machine in an organization. They serve people who administer Claude Code for that organization and want to check whether a plugin is used. This route depends on the administrator role, because Claude Code does not report a plugin's usage to its author.